`web_tools.allowed_domains` and `web_tools.blocked_domains` restrict what agents can read through the web tools, `web_search` and `web_fetch`, on a self-hosted Claude Managed Agents server. The first lists the only readable domains, and each of its entries covers subdomains. The second lists domains that no agent can read. Set one of them, not both. A third setting, `web_tools.max_content_tokens`, has no default and caps the tokens of one fetched page that `web_fetch` returns to the model.